Anthropic's "Prompting best practices" page is the prompt engineering reference for current Claude models, a group that includes Claude 4.6 and later models and Claude Haiku 4.5. It has three parts. Model-specific guidance explains where one model behaves differently and what to change in a prompt. General techniques cover general principles, output and formatting, tool use, thinking, agentic systems and capability-specific tips. Migration considerations describe what to change in prompts written for earlier generations of Claude.